A property manager named Gus asks Claude to summarize the lease PDF that a tenant emailed him. Claude finds the message but cannot read what is inside the attached file. This is a current limitation of Claude's Gmail connector: attachment content is not directly accessible through Gmail, only attachment metadata, which is information about the file and not its contents. If the lease is also in his Google Drive, Claude's Google Drive connector can read PDFs there, extracting text only.

Gus has fifteen years of mail in his account, so two more limits concern him. Some advanced Gmail filters may not be supported by the connector, and performance may vary for large mailboxes like his.